The Taktile plugin, listed in the Claude marketplace on claude.com, is a connector between Claude and Taktile, a platform for automated decisions in financial services. It brings the user's Taktile workspace into Claude. The listing sums up its purpose in one line: "Build, test, and explain automated decisions in Taktile." An "Add to Claude" link appears on the listing page.